**Conversation content under the Locked down profile**

The Locked down security profile, the most restrictive example configuration of Claude Desktop on third-party (3P), does not keep conversation content away from Anthropic-operated infrastructure on every provider. On Microsoft Foundry, the Claude models behind the inference endpoint run in an Anthropic-operated service, so the content still arrives there. The Claude API, Claude Platform on AWS, and Claude Models on Google Cloud (Anthropic managed) share this property.